Short requests come out fine in a product manager's AI writing feature, yet customers who paste in long reports keep complaining. She wonders whether another team has measured that gap and how harshly it judged the result.

Gamma, an AI-powered presentation platform, found the same split, according to Anthropic's customer story. Once it became clear that the AI generation flow was a primary driver of business growth, the team dug into its data to see how well its initial large language models (LLMs) were performing. Those LLMs did well on simple tasks, such as one-line prompts in English. They struggled with more advanced ones, such as turning a long document into a presentation. User feedback on the advanced use cases was about 50% positive and 50% negative. "That's an F," said co-founder Jon Noronha. "So we were on the lookout for ways to improve."